**Our agents vanished after we turned on single sign-on**

*We built agents with the shared key on self-hosted Claude Managed Agents. Now I log in as `developer`, the list is empty, and fetching by ID acts as if they never existed. Can someone share them with me?*

This is how the `developer` and `user` roles work: neither can see a resource created by someone else. That covers everything made with the server API key before single sign-on was enabled. Such resources are left out of lists, and requesting one by ID returns the same response as an ID that is unknown. An `admin` or the server API key still sees everything.

As for sharing, a `developer` or `user` can't share a resource with another caller or with a group.